**Q: Hi! I'm fairly new to Claude Managed Agents. A shell command in my self-hosted sandbox overwrote a file from a read-only memory store. Several syncs went by and the file still has the wrong text. Shouldn't syncing have repaired it?**

A sync alone won't restore it. In this beta feature, a locally altered file in the directory of a store attached with `access: "read_only"` keeps its altered contents until one of two events occurs:

- The store receives a new version of that memory. The worker's next sync then replaces the file with that version.
- The worker finishes with the session and removes the store's directory.

Until then, the sandbox holds the modified text. The store was never affected, because the worker uploads nothing from a read-only store.